**`permissionMode` in a Claude Code subagent**

The `permissionMode` field in a Claude Code custom subagent's frontmatter chooses which permission mode that subagent runs in. It takes the modes' config values: `default`, `acceptEdits`, `auto`, `dontAsk`, `bypassPermissions` and `plan`. Manual mode is written `default`, and `manual` works as an alias for it.

```yaml
---
name: code-reviewer
description: Reviews code for quality and best practices
permissionMode: default
---
```

A subagent without the field inherits the permission mode of the main conversation. A value you do set is not always applied, because the main conversation's mode decides whether Claude Code uses it.